A restaurant booking bot in Java receives a tool call from Claude and needs the party size out of it. The developer writes `.input()` on the block, and the build fails.

In the Claude API Java SDK, the non-beta `ToolUseBlock` and `ServerToolUseBlock` have no `.input()` method. The arguments are read through `._input()` and then converted, either to a map or to a class of the developer's own. With `toolUse` as a `ToolUseBlock`:

```java
record MyInput(String name, int partySize) {}

toolUse._input().convert(Map.class);
toolUse._input().convert(MyInput.class);
```

The target class must be a record, as here, or have `@JsonProperty` on its fields.

The beta side differs. `BetaToolUseBlock`, used with `client.beta().messages()`, does have `.input(MyInput.class)`. The booking bot calls `client.messages()`, so `._input().convert(...)` is its route.